**Deny rules across Claude Code settings scopes**

Deny rules in Claude Code are evaluated before allow rules, whichever settings scope they come from. When user settings allow a permission and project settings deny it, the deny rule blocks it. The opposite arrangement gives the same outcome: a deny in user settings blocks an allow in project settings. Between user and project scope, what decides the conflict is the rule's type, not the file that holds it.